**Q: My bill went up slightly on the very first request after I turned on Claude prompt caching. Is that a fee for the breakpoints I added?**

A: No. `cache_control` breakpoints are free, whatever their number; they only control which sections can be cached independently. What you saw is a cache write: new content written with the 5-minute TTL (time to live) costs 25 percent more than base input tokens. The savings come on later requests, where cached content is read at a price far below uncached input. That read price differs by model, so look up the rate for yours. Anything left uncached is billed as regular input tokens.